**How do I download what was actually said in a cloud Cowork session through the Compliance API?**

Call the remote session messages endpoint, `GET /v1/compliance/apps/sessions/remote/{session_id}/messages`. It returns the transcript: user prompts, assistant responses, and tool calls with their results. Remote sessions are those that run in the cloud in Anthropic-managed environments. The endpoint is available only to Claude Enterprise organizations, with coverage of some products in beta, and needs a Compliance Access Key with the `read:compliance_user_data` scope. Send the key in `x-api-key`:

```bash
curl --fail-with-body -sS \
  "https://api.anthropic.com/v1/compliance/apps/sessions/remote/cse_01WpQrStUvXyZaBcDeFgHjK6/messages" \
  -H "x-api-key: $ANTHROPIC_COMPLIANCE_ACCESS_KEY" \
  -H "anthropic-version: 2026-10-21"
```

An Admin API key doesn't work here and gets 403 Forbidden.